**History cleanup by the C#, Go, and Java fallback middleware**

The client-side refusal fallback middleware (beta) in the C#, Go, and Java Claude SDKs removes more than the `fallback` blocks that mark model handovers. In a history turn that has such a block, it also removes these blocks ahead of the last one: thinking blocks, `connector_text`, every `tool_use`, and each `server_tool_use` that has no result. The cleanup happens before the request is sent.